**`forceLoginOrgUUID`**

`forceLoginOrgUUID` is a Claude Code managed setting that makes a computer follow the organization's Enterprise Admin Console and refuse other organizations. By itself, the key doesn't require the organization sign-in. A developer who never signed in can still start a session on a cloud provider, and so can one who signed out with `claude auth logout`.

```json
{
  "forceLoginOrgUUID": "xxxxxxxx-xxxx-xxxx-xxxx-xxxxxxxxxxxx"
}
```